**`x-claude-code-managed-settings-checksum` (Claude Code request header)**

`x-claude-code-managed-settings-checksum` is a request header from Claude Code, version v2.1.327 or later. Its value is a `sha256:` hash of the managed settings that the session loaded. An operator of an LLM gateway, the service that relays Claude Code's requests to a model provider, can read the value to spot machines whose settings are out of date. The hash is sensitive and deserves the same care as the `managed_settings.resolved_sha256` attribute. It should not serve as a security control.